A tool call that isn't auto-approved in Claude Code even under `bypassPermissions` may be a connector tool your organization set to `ask`, provided that setting reaches the session. It may also be a tool matched by an explicit ask rule; no permission mode overrides those, apart from cases like a bare `Bash` ask rule where sandbox auto-allow takes the prompt's place. Some actions outside every mode's auto-approval can still be approved, and the mechanisms for that are a mod or a `PermissionRequest` hook.